**First MCP server here. What's the JSON for returning a simple text message from a tool?**

Return a text content item. In the Model Context Protocol (MCP) specification version 2026-07-28, it has a `type` of `"text"` and a `text` field that holds the string:

```json
{
  "type": "text",
  "text": "Tool result text"
}
```

The item goes inside the `content` field of the tool result, which is the field for unstructured content. Since `content` can hold multiple items, a text item may sit alongside others of a different type, such as an image or a resource link. Like every content type in a tool result, it can also carry optional `annotations` describing audience, priority and modification time.